**Effort estimate: adding a beta feature to the TypeScript deploy bot**

*Current state.* The bot uses Anthropic's TypeScript SDK and async tools on the Claude Messages API. When a build tool is called, it answers right away with a running result and posts the outcome once the build ends.

```typescript
const client = new Anthropic({ maxRetries: 10 });
const tools: Anthropic.ToolUnion[] = [
  { type: "wait_20261101", name: "wait", max_wait_seconds: 600 },
];
const started: Anthropic.ToolResultBlockParam = {
  type: "tool_result",
  tool_use_id: call.id,
  content: "The build is running.",
  status: "running",
};
```

`maxRetries` is camelCase because it is a client option, while request fields such as `max_wait_seconds` are snake_case. No beta header is sent, since async tools don't require one.

*Requested change.* Turn on a beta feature, with server-side `fallbacks` as the candidate.

*Work items.*

1. Route requests through `client.beta.messages.create` and include the beta header of the new feature.
2. Retype the tool list as `Anthropic.Beta.BetaToolUnion` and the results as `Anthropic.Beta.BetaToolResultBlockParam`.
3. Retype messages as `Anthropic.Beta.BetaMessageParam` and response blocks as `Anthropic.Beta.BetaContentBlock`.
4. If `fallbacks` is chosen, check the separate rule for fallback models used with async tools.

*Out of scope.* The code that tracks running builds, holds wait calls and sends late results needs no redesign, because the beta types already define `status` and the wait tool.

*Python sibling.* The same scope applies to our Python bot: a new `create` call and new type names. It would import `BetaToolUnionParam`, `BetaToolResultBlockParam`, `BetaMessageParam` and `BetaContentBlock` from `anthropic.types.beta`.